`composer require "anthropic-ai/sdk" "guzzlehttp/guzzle:^7"` installs the Anthropic PHP SDK for the Claude API, along with Guzzle under the version constraint `^7`. After the install, the quickstart script `quickstart.php` makes the packages available by requiring Composer's autoload file near its top, and the `php` command executes the script.

```bash
mkdir claude-quickstart && cd claude-quickstart
composer require "anthropic-ai/sdk" "guzzlehttp/guzzle:^7"
```

```php
<?php
require 'vendor/autoload.php';
```

```bash
php quickstart.php
```